Custom tools in Anthropic's orchestration mode example (Python SDK, Claude API, `claude-opus-5-6`) spell out a description and an `input_schema`, yet shell access takes only a type and a name. The difference is that Anthropic defines this tool. Running the commands remains the application's job: its handler executes them locally and unsandboxed. Subagents, the parallel agents that each handle one subtask, receive the tool in their `tools` list. The type string to declare is `bash_20250124`, paired with the name `bash`.

```python
BASH_TOOL = {"type": "bash_20250124", "name": "bash"}
```